The only developer at a coffee roaster's subscription shop is writing notes so that a colleague can link an Amazon S3 bucket to their Claude organization. The screens to describe are the **Connect storage** dialog in the Claude Console, which sets up customer-owned storage for Enterprise Frontier Safeguards (EFS, in beta). That feature keeps a workspace's Sealed Safety Data in your own bucket.

1. Select **Amazon S3** and click **Continue**.
2. Enter the AWS account ID, the AWS region, and a name under **New bucket name**. The name of a bucket that you already own must not be reused.
3. Under **Create in AWS**, select **CloudFormation**, **Terraform**, or **Your own tooling**, and create the resources.
4. Click **Test setup**, which lists anything to fix.

If the colleague has already run the file from **Create in AWS**, they go straight to **Test setup**.